**Q: I see `invalid_token` lines with no subject in the Claude Tag gateway sample's log. I take it the omission is deliberate? And how is `verification_unavailable` different?**

It is deliberate. The authorization log of anthropics/claude-tag-wif-gateway-sample records `invalid_token` when a token is missing, malformed or fails verification. No subject is logged in that case, because the claims of an unverified token cannot be trusted. The reason `verification_unavailable` means that the issuer's key set, which the gateway needs in order to check signatures, could not be fetched, so the response was 503. Both reasons are rejections and appear at WARNING level under the `gateway.access` logger.